The Claude Academy course "Claude on Google Cloud", which teaches the use of Claude through Google Cloud's Vertex AI, is divided into eight topic modules. In course order they are Accessing Claude with the API, Prompt evaluation, Prompt engineering techniques, Tool use with Claude, Retrieval Augmented Generation, Features of Claude, Model Context Protocol, and Agents and workflows. A final assessment follows the eighth module.